# Design note: what the Claude Code SDK offered integrations by September 2025

This note lists the capabilities that the Claude Code SDK gained between versions 1.0.77 and 1.0.109, grouped by the need each one met. The SDK was renamed the Claude Agent SDK in Claude Code 2.0.0 (September 29, 2025).

**Conversation state.** Session support arrived in 1.0.77 on August 14, 2025, together with permission denial tracking.

**Stopping work.** Version 1.0.82 (August 16, 2025) added request cancellation.

**Search scope.** The `additionalDirectories` option, also from 1.0.82, let an integration search custom paths.

**Message identity and echo.** Version 1.0.86 (August 22, 2025) added UUID support for all SDK messages. It also added `--replay-user-messages`, which replayed user messages back to stdout.

**Application-defined tools.** Custom tools as callbacks came in 1.0.94 on August 27, 2025.

**Incremental output.** Partial message streaming arrived in 1.0.109 (September 9, 2025) and was turned on with the `--include-partial-messages` CLI flag.

The two flags are easy to confuse. `--replay-user-messages` concerned user messages being sent back on stdout, while `--include-partial-messages` concerned streaming messages in partial form.

One deprecation constrains the design. Claude Code 1.0.113 (September 13, 2025) deprecated piped input in interactive mode, so an integration should not be built on piping text into an interactive Claude Code session. An integration that uses every SDK capability listed here has 1.0.109 as its minimum version, because partial streaming was the last of them to ship.